A manager at a boat-parts distributor asks one thing before the developer of an internal warranty-research assistant clicks **Save**: does this button hand anyone a new duty?

It does. Saving Enterprise Frontier Safeguards (EFS, in beta) for a Claude Platform on AWS workspace makes the Claude Console turn off Anthropic Human Review for that workspace, and under EFS it is always off. Once the change takes effect, the small, specialized team at Anthropic no longer reviews the workspace's new prompts and responses. Reviewing Safety Cases, which arrive in the bucket selected under **Safety Case and Transcript storage**, becomes the distributor's job, so reviewers should be named first.

The same save turns on Access Transparency for the workspace unless it's on already. It records Anthropic personnel access to covered data, and you can't turn it off.